**From two Slack IDs to Claude answering in a channel**

With a workspace ID such as `T01ABCD2EFG` and a channel ID such as `C0123456789`, both Slack's own, a Claude Enterprise organization can switch Claude on and instruct it through Terraform and the beta Claude Tag API. A heredoc holds the instruction text:

```hcl
resource "anthropic_beta_claude_tag_slack_channel" "incidents" {
  slack = {
    workspace_id = "T01ABCD2EFG"
    channel_id   = "C0123456789"
  }

  settings = {
    enabled = true

    instructions = <<-EOT
      Answer in the thread of the alert or report you're asked about.
    EOT
  }
}
```

`terraform apply` puts the `anthropic_beta_claude_tag_slack_channel` block into effect. Stored settings not listed are lost for good on that first apply if the channel was already set up.